To learn what per-user limit a Claude Enterprise member held before an automatically approved increase raised it, look for a non-negative integer written as a decimal string. Its unit is the minor unit of the limit's `currency`, which for USD means cents. The Anthropic Terraform provider, currently beta software, exposes this figure on the `anthropic_beta_spend_limit` resource as a String that cannot be configured, only read. Its name is `amount`, and it lives inside the block `auto_raise.reverts_to.amount`.